Lucas works on an internal IT help desk that routes requests to several specialist subagents, smaller agents that each handle one area. His team is adding one new function to the main agent, and he wants a record of which older pieces will no longer be needed once it exists.

The last field of the tool spec template in Anthropic's single-agent-loop-kit holds that record. In `skill/templates/tool_spec.md` it reads:

```
**Replaces:** which subagent tools or prompt rules this makes unnecessary.
```

Lucas lists both kinds of item there: the tools that subagents had for the same job, and the prompt rules that the new tool makes unnecessary. The field fits the kit's purpose, which is moving a multi-agent system toward one agent loop that loads skills and tools on demand. In the kit, a subagent only goes away when the eval numbers say its replacement holds.